Printing only the answer from a Claude Opus 5.6 reply takes a filter, because the model's `thinking` blocks can come before its text. Python code that assumes the opening block is text can therefore break after a migration. The dependable approach for Messages API responses is to walk through `response.content` and test each `block.type`:

```python
response = client.messages.create(
    model="claude-opus-5-6",
    max_tokens=4096,
    messages=[{"role": "user", "content": "..."}],
)

for block in response.content:
    if block.type == "text":
        print(block.text)
```